A misconception usually sits between the part of a topic that makes sense and the part that doesn't, so a request naming both sides narrows the search. Saying "I don't understand statistics" names only one side, while "I understand basic probability but I can't follow base rate arguments" marks both. Polished wording matters less than an accurate account of where you stand. Giving Claude Opus 5.5 that account at the start, which Claude Academy calls front-loading what you know, helps it find the break in your reasoning sooner.